An investment committee chair reads several company briefings the night before each meeting. She is tired of long essays that bury the figures, and asks her staff whether an AI-written preview would be any shorter.

The `earnings-preview-single` skill, in the partner-built S&P Global plugin of Anthropic's `anthropics/financial-services` repository, sets a limit through its Length Rule. The report must be concise and targets 4-5 pages when printed. The skill describes the output as dense with figures and data, with tight narrative that gets straight to the point.

On style, the rule says not to write long multi-paragraph narratives and to use tight, punchy bullet points. Its own wording is: "Every sentence must earn its place. If you can say it in fewer words, do so." The chair should therefore expect mostly data and short bullets for the single company covered.